How do you get reasoning out of an earlier Claude model that offers no adaptive thinking? You state, request by request, how many tokens the model may aim to think with, using `budget_tokens` in the Messages API. Claude then works against that figure first and starts its answer afterward. This per-request budget is extended thinking, a special case of thinking that serves no purpose on models with adaptive thinking. It is a deprecated feature that Claude 4.7 and later models reject.